**A `Δ` near zero in `claude plugin eval` results**

In the summary that `claude plugin eval` prints for a Claude Code plugin (v2.1.269 or later), `Δ` is the difference between a case's score with the plugin and its score without it. The most common first finding is a `Δ` close to zero together with a failing `tool_used: Skill` grader, the check that the skill was invoked. This pairing means Claude isn't choosing your skill on natural phrasing. Adjust the skill's `description`, run the suite again from the plugin root, and compare the results:

```bash
claude plugin eval .
```